**Three general "Important" findings in the anthropic-sdk-php REVIEW.md**

The `REVIEW.md` file of anthropics/anthropic-sdk-php, the repository of the Anthropic SDK for PHP, tells reviewers to report several things as "Important" on top of functional bugs. One is a violation of the repository's `CLAUDE.md`, and the reviewer must quote the rule that was broken. Another is a new public name, parameter or option that the pull request (PR) description does not list. A third is a behavior change that still applies with the PR's feature switched off.